**Q: In Python I leave the connection error for last. Can I keep that order when I rewrite the Claude API handler in TypeScript?**

No. In the Anthropic TypeScript SDK, `APIConnectionError` is a subclass of `APIError`, so an earlier `instanceof Anthropic.APIError` test would also match network failures and your connection branch would be skipped. Python can list it last because its preceding clause catches `APIStatusError`, a class that TypeScript lacks. The TypeScript order is `NotFoundError`, `RateLimitError`, `APIConnectionError`, then `APIError`:

```typescript
if (err instanceof Anthropic.NotFoundError) {
  // 404
} else if (err instanceof Anthropic.RateLimitError) {
  // 429
} else if (err instanceof Anthropic.APIConnectionError) {
  // network failure
} else if (err instanceof Anthropic.APIError) {
  // any other API error
}
```